# Decision guide: OAuth is failing in a Zoom Rivet app

The Zoom plugin, a partner-built Claude plugin in Anthropic's knowledge-work-plugins repository, has a Rivet troubleshooting guide in its `rivet-sdk` skill. Two of that guide's entries concern OAuth, and the state of the Rivet receiver helps tell them apart.

**Is the receiver disabled?** Look for this setting in the configuration:

```
disableReceiver: true
```

According to the guide, this setting disables OAuth flow behavior. If it is present and OAuth expectations are failing, the problem is the one called API-only mode confusion.

**Is OAuth needed together with API-only behavior?** The guide's advice for that combination is to use a receiver-compatible configuration and to relax webhook verification as documented.

**Are install page redirects failing, or is the callback returning errors?** That symptom belongs to the entry on OAuth install and callback failures, which has three checks:

- `installerOptions.redirectUri` must exactly match the OAuth redirect set in Marketplace.
- The `stateStore` value must be configured, and it must be stable.
- The receiver mode must support User OAuth.

**Does the app use the Lambda receiver?** The guide attaches a caveat about the Lambda receiver to the third check, so an app that uses it should confirm User OAuth support for its receiver mode.

The receiver therefore matters in both entries. Disabling it turns off OAuth flow behavior, and the mode that it runs in has to support User OAuth for the install and callback check to pass.